**Analytics and the Claude Enterprise Admin API for Claude Science**

Analytics and the Claude Enterprise Admin API are the two places that report Claude Science adoption and usage. Analytics, opened from the user menu, presents the figures for viewing. The Admin API returns Claude Science usage alongside an organization's other products, and it is offered on Enterprise plans only, so organizations on other plans can't use that route.